An esports league has one agent for brackets and another for prize payouts, and neither can reach all the tools on the league's MCP server. Its developer needs an agent that can, to check the Keycloak realm that accepts grants signed by the league's self-hosted Claude Managed Agents deployment.

The answer is a test agent whose Keycloak user holds the role of every scope. It is created with the usual steps for adding an agent: add a user with no group, assign the roles on the **Role mapping** tab, and link the identity provider on the **Identity provider links** tab, with the agent ID as **Username** and the grant's `sub` as **User ID**.

That breadth carries a risk. Whoever can start the test agent's sessions has every scope, payouts included, so the developer deletes its user after any testing.